App-side usage logs are records of `response.usage` that an application writes for each Claude API request. If they already exist, they convert three guesses into measurements: the prompt-cache hit rate, the division of tokens between input and output, and the spend on thinking tokens. Reading them requires no new API calls, so the API cost of the measurement is zero. The sample to ask for is one representative day of logs, collected before cost levers are ranked on estimates.